**Q: I've used the Plug button in tres-recon-gaps plenty. I figure the Auto-fill prompt carries the same direction and amount fields. Does it?**

It doesn't. The Auto-fill prompt in the dashboard of the tres-recon-gaps skill, from the TRES Finance plugin for Claude Code, has no direction or amount field. It is a self-contained one-liner asking Claude to create a gap-fill rule with a daily interval:

```
Please create an auto gap-fill rule for wallet "<name>" (<short-address>), asset <symbol> on <platform>, with a daily interval.
```

The placeholders cover the wallet name, its short address, the asset symbol and the platform. Direction and amount appear in the Plug prompt, which requests a one-time plug. After the "⟳ Auto-fill" button copies this line, you paste it into the Claude chat.